**Q: Am I right that when Claude builds a deck with the competitive-analysis skill, a heading like "Margins" wouldn't pass its own review? And what's the rule on charts?**

You're right about the heading, when the wording is left to Claude. The quality checklist in the competitive-analysis skill, part of the Market Researcher plugin in Anthropic's financial-services repository, has a content check that reads "Slide titles state insights, not topics." "Margins" names a topic, while a title saying which competitor leads on margin states an insight. A title that you dictate is a different case, since the checklist's prompt fidelity checks require user-specified titles to match verbatim. For charts, the content checks require that "Charts are real chart objects," which Claude is told to confirm before finishing the deck.